# Code review: a Python formatter for Compliance API settings changes

This Python function formats one entry from the `updates` array of a `claude_user_settings_updated` activity, as returned by the Claude Compliance API at `GET /v1/compliance/activities`:

```python
def describe(update):
    state = "on" if update["current_value"] else "off"
    return f'{update["type"]}: {state}'
```

**The field is optional.** `gdrive_enabled`, `google_drive_search_enabled`, `gmail_integration_enabled`, `google_calendar_integration_enabled`, `multimodal_pdfs_enabled`, `research_mode_enabled` and `computer_use_enabled` are boolean entries, yet `current_value` and `previous_value` can be null or absent. Indexing raises `KeyError` on an absent value, and null prints as "off". The same holds for `account_advisor_memory_enabled`, the user's own on/off setting for the account advisor's memory in the organization the event names. (Among the first seven, only Google Calendar changes are currently recorded, but older events may list the rest.)

**Thinking mode is a string.** `thinking_mode_enabled`, which older events may contain, takes `"adaptive"`, `"extended"`, `"off"`, `"unspecified"` or null. The string `"off"` is truthy in Python, so the function would print "on".

**Two entries hold maps.** `cli_op_permissions_enabled` gives the CLI operation permissions just before and just after the change as maps of strings or null. `mcp_tools_enabled` uses maps of booleans. Even with `organization_id` set, those maps may include only the changed tools or be null or absent, since the MCP tools setting covers all of the user's organizations.

Suggested revision:

```python
def describe(update):
    value = update.get("current_value")
    if value is None:
        state = "no value"
    elif isinstance(value, bool):
        state = "on" if value else "off"
    else:
        state = value  # enum string or map, shown as returned
    return f'{update["type"]}: {state}'
```